**The `/pdf-viewer:annotate` command**

Anthropic's GitHub repository anthropics/knowledge-work-plugins contains the PDF Viewer plugin, which lets a user view, annotate and sign PDFs in a live interactive viewer. One of its commands, `/pdf-viewer:annotate`, handles collaborative markup. Claude proposes annotations and applies them one section of the document at a time, and the user looks over each batch in the live viewer before Claude continues. The command's argument is a path or URL to the PDF, as its argument hint shows:

```
/pdf-viewer:annotate [path-or-url]
```

By default the command follows an AI-driven workflow of seven steps, in this order: Open, Understand, Propose, Apply, Review, Iterate and Finish. The first two steps come before any markup is suggested.

In the Open step, the command tells Claude to bring the PDF up with the `display_pdf` tool. If the document is already open, Claude is told to use the existing `viewUUID` instead.

In the Understand step, Claude is instructed to read what the document says. It does this by calling the `interact` tool with `get_text` on the first page range, and that range is limited to 20 pages or fewer. The remaining five steps cover suggesting annotations to the user, placing them, checking them together, repeating for later sections and wrapping up.